**Design note: a high-throughput Claude integration, as of the Claude 3 era**

This note collects the design inputs that the evaluation set of the Claude Cookbook guide "Retrieval augmented generation" (July 2, 2024) recorded. The model and capability statements were written for Claude 3 models and describe that period only.

**Model.** Claude 3 Sonnet was described as the model with the optimal balance between intelligence and speed for high-throughput tasks. Sales forecasting and targeted marketing were the examples given.

**Capabilities.** Four were listed as making Claude suitable for enterprise use cases at the time: a 200K token context window, tool use for integration with specialized applications, multimodal input, and enterprise-grade security and data handling for sensitive information.

**Integration pattern.** Work can reach the service in two ways. In a push-based approach, the other system calls a webhook. In a pull-based approach, the service makes calls to check for work.

| | Push-based (webhooks) | Pull-based |
|---|---|---|
| Strength | More scalable | Easier to implement |
| Cost | Security implications of exposing a public endpoint | Inefficient, because it makes unnecessary calls |

For a service where volume is the main concern, scalability points toward webhooks, and the team then has to address the public endpoint. A team that values a simple build can pull and accept the wasted calls.

**Prompting.** A service that handles many similar requests benefits from examples in the prompt. On complex tasks they cut down misinterpretation, hold the output's structure and format steady, and make Claude's results more accurate.